**Q: Is there an audit event for magic links used as a second step on SSO?**

There is. The Compliance API's activity feed, available at `GET /v1/compliance/activities`, has an activity type named `sso_second_factor_magic_link`. An activity of this type records that an SSO second factor magic link was used.

To list only these events, filter by type:

```
GET /v1/compliance/activities?activity_types[]=sso_second_factor_magic_link
```

Each record has an `actor`, along with the optional fields `id`, `created_at`, `organization_id` and `organization_uuid`. Results are paginated, and a page can hold fewer than `limit` activities while `has_more` is still `true`, so continue requesting pages until `has_more` comes back `false`.